Polling works, results come back, and yet a tabletop-game assistant cannot load its saved campaign notes. The developer runs the worker on his own server and has confirmed that his key is valid, so the rejections on the notes puzzle him.

The campaign notes live in a memory store, storage that Anthropic hosts and that a Claude Managed Agents session can attach (the product is in beta). His key is the environment service key, `ANTHROPIC_ENVIRONMENT_KEY`, which covers polling the work queue and submitting results. The memory store endpoints reject it.

From a self-hosted sandbox, memory store access requires the per-session `secret` carried on the claimed work item, spelled `Secret` in C# and Go. He needs to forward that value into the sandbox serving that session, and only that one, without logging it or storing it in an image or shared volume.